Two quantities separate the ways of building with Claude: how much control stays with the developer, and how much of the implementation Anthropic takes on. A team that values control above all lands on the Messages API. One that wants to hand off as much as possible lands on Claude Managed Agents. For a position between those ends there is the Claude Agent SDK, which supplies the agent loop and tool execution in a process that the team operates.